**Q: Which Fable version does the `fable` alias pick in Claude Code, and when did that change?**

It depends on your Claude Code version. The alias started on Fable 5, which it resolved to on every provider in the versions before v2.1.154. In v2.1.257 it changed to resolve to Fable 5.1, and in v2.1.321 it changed again to Fable 5.2. Both of those changes carried the same exception: they did not apply to Claude apps gateway sessions. Outside the gateway, a release from v2.1.257 up to just before v2.1.321 gave Fable 5.1, and v2.1.321 moved to Fable 5.2.